When a response carries `X-Deny-Reason`, a client should treat its connection as finished, whatever `Connection: keep-alive` in the same response suggests. The reason is that the proxy drops the connection as soon as it has written a refusal of its own making. A few refusals may leave it open, among them `tunnel_required` and the parent proxy's own refusals, but the advice against reuse still holds. The proxy in question is srt-proxy, the standalone HTTP proxy of Anthropic's Sandbox Runtime.